Lena found a line in her predecessor's gateway file that seemed to promise that the team's Claude Code rules would be passed along to the desktop app. Her Claude Desktop installs connect through `bootstrapUrl`, and the rules plainly were not arriving in the Code tab.

The line was `serve_to_desktop: true`, in a managed policy of the Claude apps gateway's `gateway.yaml`. It is a legacy way to offer a policy's `cli` settings, its block of Claude Code settings, to Claude Desktop's Code tab. When Claude Desktop connects through `bootstrapUrl`, it has no effect.

The recommended route is the `code` key, which takes the same contents as `cli` and can cover the Code tab. Lena renames every `cli` block to `code` and deletes each `serve_to_desktop` line in that same edit. The switch needs gateway v2.1.296 or later, a `desktop` key, and prepared user machines, and it turns off web search in Claude Desktop.